A developer who already subscribes to participants' video with the Zoom Video SDK for Windows should not assume that viewing remote screen shares works the same way. The two kinds of subscription differ, and the Zoom plugin's video-sdk/windows skill (in the anthropics/knowledge-work-plugins repository) flags this in bold. For anyone who wants to view screen shares, the skill's reading list starts with a dedicated example named Screen Share Subscription, followed by the SDK Architecture Pattern for the event-driven pattern.